The README of commerce-builder, Anthropic's Claude Code plugin in anthropics/commerce-agents, lays out a path of four steps. First, run `/scaffold-commerce-agent` and wire the backend methods it stubbed; with an agent already running, use `/review-commerce-agent` and the rows it converts. Second, run `/add-commerce-flow` for each flow in the v1 index. Third, run `/author-commerce-evals`, and re-record after every prompt, skill, or runtime change. Fourth, deploy as described in the repository's `docs/deployment.md`.